**Getting in-house plugins to members of a Claude organization**

A team that keeps its own plugins in a GitHub or GitLab repository can put them in front of everyone in its claude.ai organization by connecting that repository in **Organization settings**, on the page called either **Plugins & skills** or **Plugins**. The organization controls how available each plugin is. Members browse the result at **Customize > Plugins**, or directly at **Plugins** when their sidebar has that entry rather than **Customize**. This way of distributing plugins is organization sync.